Vaisala Xweather is a plugin listed in the Claude marketplace on claude.com. Its listing describes it as providing access to weather intelligence across three time frames: real-time, forecast and historical. The stated uses for that weather information are analysis and planning. The listing's short tagline reads "Access real-time, forecast, and historical weather," and the page carries an "Add to Claude" link.